**Single cell and spatial analysis by conversation**

A biologist who wants to examine their own sequencing data, or a core lab that needs batch processing done quickly, can carry out single cell and spatial analysis by talking with Claude. The Claude for Life Sciences integration behind this workflow is 10x Genomics. Using it means working in the Claude Desktop App, because it comes in the form of a Desktop Extension.